**Two notices, no separate message to carry them**

An application running a Claude agent wants to report the time spent so far and also to warn that only one call remains, and it has decided to put both inside messages it already sends. The time reading, known as the elapsed-time clock, closes the newest user message. The warning, known as the last-call message, closes every one of that turn's tool results. Sending either as a new message is the alternative. Text placed in or right after a tool result can look like prompt injection to some models, which is worth verifying for the model in use.